**Q: How should a skill for a Claude Code plugin be laid out and written?**

The skill-development skill in Anthropic's plugin-dev toolkit teaches these conventions. A skill is a SKILL.md file with YAML frontmatter. It follows progressive disclosure, ordered as metadata → SKILL.md → resources: in plugin-dev's own skills, metadata is always loaded, the core SKILL.md loads when triggered, and references and examples load as needed. The trigger description should be strong and use specific phrases. Writing style is imperative/infinitive form and third person. Bundled resources are organized into three directories: `references/`, `examples/` and `scripts/`.